**I'm new to Claude Code's auto mode. When it blocks something Claude tried to run, how do I know what was blocked and what happens next?**

The message itself tells you, as of Claude Code 2.1.314. That release, dated October 30, 2026, improved the messages shown for calls that auto mode blocks. Each one names the command that was stopped. It also explains that Claude may retry and that auto mode checks the call again. Finally, it points you to `/permissions` as the place to review the blocked call; in the same release, the review tab there was named Recently blocked.